**We generate upload names from email subject lines. What could break?**

*Some subjects are blank, some are enormous, and lots start with "Re:". This is for the Claude Files API.*

All three cases can trigger a 400 invalid file name error. A name must be 1–255 characters long, so an empty subject is too short and a very long one can exceed the maximum. "Re:" fails because the colon is forbidden.

The full forbidden set is `<`, `>`, `:`, `"`, `|`, `?`, `*`, `\`, `/` and Unicode characters 0–31, a range that includes tabs and line breaks. Remove or replace those characters, shorten the result to 255 characters at most, and supply a fallback name when nothing is left. Files can't be renamed after upload, so settle on the name first.